**Q: Am I reading this correctly that a mere IDE suggestion can fail lint in the Anthropic C# SDK?**

Yes. Lint in anthropics/anthropic-sdk-csharp consists of `dotnet csharpier check .`, using a pinned version obtained through `dotnet tool restore`, plus `dotnet format style` and `dotnet format analyzers` at info severity. Because the severity is info, even IDE/CA suggestions fail the check. CI, rather than a local run, has the final say on whether lint passes. When a finding comes up, the repository's CLAUDE.md prefers fixing it over suppressing it, and it asks for a comment on any suppression that is genuinely needed.